# Why hooks and `env` from the gateway don't apply in Cowork or Chat

Hooks, `env` values, and scoped permission rules such as `Bash(npm *)` set in a Claude apps gateway policy never arrive in Claude Desktop's Cowork or Chat sessions. Claude Code clients that signed in with `/login` do get them. The Code tab falls in between: its session picks these keys up if the Code tab's conditions are met and the keys are written in the policy's `code` block rather than its `cli` block.